**Saying No to the `--add-dir` trust prompt**

*Q: If I launch Claude Code with `--add-dir` and answer No when it asks whether I trust the directory, it quits, right? That's how I remember it.*

That was the earlier behavior. Claude Code 2.1.336, from December 3, 2026, changed what No does at the startup `--add-dir` trust prompt: in most cases the session starts without that directory instead of exiting. The wording "in most cases" matters, because the change didn't promise that result every time. If what you want is to leave, press Esc at the prompt, which still exits. In short, No declines the extra directory and usually continues into the session, and Esc ends the launch.